**Narrowing a Linear issue list by field value**

Unassigned Linear issues are selected with `{ assignee: { null: true } }`, and completed and canceled issues are left out with `{ state: { type: { nin: ["completed","canceled"] } } }`. A range on a date or number uses `lt`, `lte`, `gt` or `gte`. Text matching on strings uses `contains`, `notContains`, `containsIgnoreCase`, `startsWith` or `endsWith`. For any field type there are `eq`, `neq`, `in`, `nin` and `null`. The linear-api skill in claude-tag-plugins calls these operators comparators, and the Linear GraphQL API writes each as `{ field: { op: value } }`.

```graphql
{ createdAt: { gt: "2025-01-01" } }
{ title: { containsIgnoreCase: "Crash" } }
```